To receive a proposal from Claude Code as a file, state the format in the request:

```text
Write the proposal as a .docx
```

Asking for a Markdown file in the repository works too. A README needs no such instruction, since documents that are part of the codebase are kept as files anyway. The format matters for documents aimed at other readers, which go to Claude Docs when that claude.ai connector is connected.